**Q: Writing a glossary for our team wiki. Is "dynamic workflow" just a fancier name for a workflow in Claude Managed Agents?**

Give them separate entries, and add a third. *Dynamic workflows* is the name of the feature, currently in beta, that allows an agent to write workflows and start runs. A *workflow* is the thing the agent writes: a program that runs many agents and combines whatever they return. A *workflow run* is a single execution of one such program.

Here is a sentence that uses all three correctly: "We turned on dynamic workflows, the agent wrote a workflow to compare supplier contracts, and the workflow run executed on the server in the background."